Lucía is building a product-description generator and tests it inside a Claude Code cloud session, using an API key from her own Claude Console account. In mid-December 2026 the test calls begin to fail, although the key is valid and belongs to her.

Starting the week of December 14, 2026, some Claude API calls that your code makes with another organization's credential fail in Anthropic-hosted sessions whose cloud environment has **None** or **Limited** network access. Lucía's session uses the **Default** environment, which is **Limited**. Her Console key counts as another organization's credential because cloud sessions run in her claude.ai organization. To keep using the key, she can run the generator on her machine, in CI, or on her servers. If it has to run in the session, she can allow her Console organization on her plan's **Capabilities** page.